Ableton Knowledge, Ableton's experimental plugin for asking Claude about Ableton products, includes a privacy statement on its Claude marketplace listing. It reads: "All searches run locally on your machine. This tool does not make any network requests or API calls beyond what Claude makes itself." The claim covers the plugin's own behavior and leaves aside the requests that Claude makes.